Someone installing the legal-clinic plugin from Claude for Legal gets CourtListener, Descrybe and Courtroom5 among its default connectors, and no other plugin is listed with all three. The ip-legal and law-student plugins each include two of them, CourtListener and Descrybe. In litigation-legal, CourtListener is the only one of the three. These assignments come from the table in CONNECTORS.md of anthropics/claude-for-legal, which lists the connectors in each plugin's default `.mcp.json`.